**I figured that pulling a tool from the agent would kill whichever script was waiting on it. Instead my idle session woke up by itself. Bug?**

That's the intended behavior in Claude Managed Agents with async tools (beta). When you update the agent's tools on the primary thread and remove the tool of a call that waits on you, the server closes only the call. Its script receives the error and carries on, so the session can turn `running` without any event from you. The timing isn't always immediate: the close can be held until the thread next runs, for example after your next `user.message`. Confirming the call during that gap doesn't allow it. To end the script itself, interrupt the agent.